Setting up Anthropic's Corporate Counsel Plugin produces a practice profile at `~/.claude/plugins/config/claude-for-legal/corporate-legal/CLAUDE.md`, a configuration file that stays in place when the plugin is updated. The file is modular and includes only the sections relevant to the practice areas the user turned on. It gets written at the end of a first-run process in which the user picks modules and answers brief, targeted questions about each active one. That process starts with this command:

```
/corporate-legal:cold-start-interview
```